**`flagged` vs `p0` vs `all` in `modernize-review`: what's the difference?**

These are the scope values for the `modernize-review` command in the code-modernization plugin for Claude Code. Rules already decided are skipped first, and the scope picks among the undecided business rules:

- `flagged` is the default. It covers rules of priority P0 that have a suspected defect, an SME (subject-matter expert) question or less than High confidence, plus any rule that the brief's open questions name.
- `p0` covers every P0 rule.
- `all` covers every rule.

A P0 rule with High confidence, no suspected defect and no SME question is left out under `flagged` unless the brief's open questions name it, but it is asked under `p0` and `all`.